**`access_control` in Claude apps gateway**

`access_control` is the `gateway.yaml` setting that limits which client addresses a Claude apps gateway serves. The minimal quickstart configuration for this self-hosted Claude Code gateway doesn't include it, and with that configuration the gateway serves any client address. An administrator who wants to narrow the set of addresses that get served has to set `access_control`.